Marco already uses a recipe-database tool in Claude Desktop and wants it in his terminal as well. All he has is the settings snippet from the tool's instructions, and he assumed he would need to translate it field by field:

```json
{
  "mcpServers": {
    "example": {
      "command": "npx",
      "args": ["-y", "<MCP_SERVER_PACKAGE>"]
    }
  }
}
```

No translation is needed here. An `mcpServers` block written for another MCP (Model Context Protocol) client, such as Claude Desktop, uses the same wrapper key and entry shape that Claude Code reads. The command `claude mcp add-json` takes the object inside `mcpServers`, not the wrapper, so Marco's snippet becomes:

```bash
claude mcp add-json example '{"command":"npx","args":["-y","<MCP_SERVER_PACKAGE>"]}'
```

Two kinds of entries do need a repair first: one with a `url` but no `type`, and one whose key has characters other than letters, numbers, hyphens, and underscores.